Asking `claude-opus-5-6` for the heading of example.com through your own browser driver (beta browser toolset) follows the same steps in both Anthropic SDKs: create the driver, create a streaming tool runner, and read each message. TypeScript closes the driver by hand:

```typescript
try {
  const runner = client.beta.messages.toolRunner({
    model: "claude-opus-5-6",
    max_tokens: 1024,
    tools: [browser],
    messages: [{ role: "user", content: "Open example.com and tell me the page heading." }],
    stream: true,
    runToolsEagerly: true
  });
  for await (const stream of runner) {
    console.log(await stream.finalMessage());
  }
} finally {
  await browser.close();
}
```

Python opens the driver in a `with` block, passes `stream=True, run_tools_eagerly=True` to `client.beta.messages.tool_runner`, and calls `stream.get_final_message()` in a `for` loop.